Amara's language-practice bot rewrites its conversation summary after every message, even a one-word reply. She would rather refresh it only when a meaningful amount of new material has piled up.

`InstantCompactingChatSession`, the Python class in the Claude Cookbook recipe "Session memory compaction" (Anthropic SDK, `claude-sonnet-4-6`), has a parameter for this. `min_tokens_between_updates`, with a default of 2000, is the number of new tokens needed to trigger an update of the session memory, which is the background-built summary of the conversation. It comes into play only after the initial memory exists, as the first check in this method shows:

```python
def _should_update_memory(self) -> bool:
    if self.session_memory is None:
        return False
    tokens_since = self.current_context_window_tokens - self.tokens_at_last_update
    return tokens_since >= self.min_tokens_between_updates
```

Before the first summary, a different threshold, `min_tokens_to_init`, decides when memory is created.